**Seeing which field of a CMEK external key config changed**

When a CMEK external key config gets a different display name, geo or provider config, the Claude Compliance API activity feed can report the change field by field. Each changed field is an entry with a `previous_value` string, a `current_value` string and a `type` of `"display_name"`, `"geo"`, `"provider_config"` or `"unspecified"`. These entries sit in the `updates` array of the `org_external_key_updated` activity from `GET /v1/compliance/activities`. That array is optional, so code that parses the feed should allow for its absence.